**Zocks: An AI Assistant for Financial Advisors**

Zocks is an AI assistant built for financial advisors. It appears on the Claude Marketplace under the heading "AI Platform for Financial Services" and is marked as powered by Claude. By the company's own count, it is trusted by 5,000+ firms.

The central idea in Zocks is the client profile. According to its Marketplace listing, Zocks takes what clients tell their advisors and turns it into one client profile that the whole firm can act on. It then applies that profile to three kinds of work:

1. Finding growth opportunities and service gaps across the book, meaning the firm's existing set of clients.
2. Flagging life events so that advisors can reach out.
3. Keeping CRMs (customer relationship management systems), plans, and follow-ups current automatically.

The product connects to a firm's existing software in both directions. Zocks reads from the tools a firm already runs and writes back to them. The listing adds that Zocks comes with the controls and reporting to deploy across the organization.

Firms buy Zocks through the Claude Marketplace. An organization that has an existing Anthropic commitment can apply that commitment to Zocks, and the listing invites organizations to contact the team to find the right path for them.